An analyst named Odile wants a warning only when changing models would throw away cached work. A warning on every switch annoyed her so much that she began ignoring it.

Two input fields of Claude Code's `PreModelSwitch` hook (v2.1.251 and later) let her be selective. The hook runs before a model switch that she or a client asked for. `prompt_cache_warm` is a boolean stating whether the current model's prompt cache is likely still warm. When it is `true`, going ahead with the switch forfeits that cache. `cache_ttl` is a string giving the prompt cache lifetime of the main conversation at the moment of the switch, and it is either `"5m"` or `"1h"`.

```json
{
  "prompt_cache_warm": true,
  "cache_ttl": "5m"
}
```

Odile's hook can stay silent when `prompt_cache_warm` is `false`. The flag reports what is likely, so it is no guarantee.